# Worked example: answering a one-star review about a nine-day wait

The review-reputation skill in Anthropic's Small Business plugin teaches its negative-review pattern through a sample complaint. It presents the review and Claude's draft together, so that the owner weighs the reply against the words it answers:

```
★☆☆☆☆  Google · Jul 12 · Dana R.
"Waited nine days for a part and had to call three times to get an update."

Draft reply:
  Nine days for a blower motor is too long, and you shouldn't have had to
  chase us for updates. We've changed how we order parts so this doesn't
  repeat. Call me directly at 555-0142 and I'll make the wait right. — Ray

Post this, edit it, or skip it?
```

The draft follows the skill's four parts in sequence. It opens by naming what went wrong, the nine days, so the reviewer can tell the complaint was read. Next it reports a change in parts ordering. That sentence belongs only if the change is genuine; otherwise it is dropped, and no policy is invented to fill the gap. Third, it moves the matter offline through a real route, a name and a phone number. Then it stops, with no policy explanation and no remarks about a busy season.

The skill contrasts this with a failed version that begins "We're sorry you feel this way," appeals to what "our records show," and notes that "parts orders can take 5-7 business days." That reply is faulted as defensive, as citing policy at an upset person, and as a rebuttal that every future customer who finds it will read.

Two limits apply as well. The reply stays under 60 words, since a long one reads as arguing. It should also go up within a couple of days, because the same words a month later look like damage control.